**Q: If the Claude API resends spans uncompressed after my endpoint refuses gzip, does the second attempt get a fresh timeout clock?**

Only partly. An OpenTelemetry delivery from the Claude API times out after 10 seconds in total, and any resend counts inside those 10 seconds. A slow rejection of the compressed request leaves less time for the uncompressed one.

Two shorter limits apply to each request separately. Your endpoint has 5 seconds to complete the TLS handshake and 5 seconds to send the response headers. Missing a limit is a timeout, which the API retries later, a limited number of times. An endpoint that refuses gzip with `400`, `406`, `415` or `422` should therefore reply quickly.